Claude for Manufacturing's daily-production-report skill has a rule for ambiguous labels when it sets up the floor view, a schematic that places each machine's numbers where the machine stands. If a label on the floor plan could be either of two assets, the skill tells Claude to propose neither and ask which one it is. The floor view is designed to prevent a machine from appearing with another machine's OEE (overall equipment effectiveness) because a label was matched by guess or a small label was misread.